**Decision guide: wait, retry, change something or escalate after a Zoom Meeting SDK for Web error**

This guide sorts join errors by next action, using the solutions in the error-code reference of the Zoom plugin, a Claude plugin in Anthropic's knowledge-work-plugins repository.

**Wait** while `4000` RE_CONNECTING is reported, since the client is reconnecting to the meeting. Waiting for the host also answers `3008` MEETING_NOT_START, and the alternative there is "join before host".

**Retry** after server trouble. `4009` SERVER_ERROR is an internal server error and `3621` NO_RESPONSE_FROM_WEB is a server timeout. After `4001` DISCONNECT, check the network and then try rejoining.

**Correct the request** when its contents are wrong. `4003` INVALID_PARAMETER sends you to check all required join fields. `3001` ERROR_NOT_EXIST and its alternate `3610` say that the meeting does not exist, so verify the meeting number. `3003` ERROR_NOT_HOST is resolved by starting with the host's ZAK token, the value of the `zak` join parameter.

**Look for an existing session** in two cases. `3005` ANOTHER_MEETING_RUNNING means the user is in another meeting and must leave it first, and `4008` PARTICIPANT_EXIST means the user is already a participant.

**Switch the way of joining** when the browser is the obstacle. With `3611` USE_DESKTOP_OR_MOBILE, browser join is disabled and the Zoom desktop or mobile app is the route in. With `3608` TSP_NOT_SUPPORT, TSP audio does not work on web, so choose computer audio or phone.

**Escalate** when someone else holds the decision. An admin must enable the web client after `3603` NOT_SUPPORT_WEBCLIENT, and `3620` EMAIL_BLOCKED, an admin's block on the email, goes to the account administrator. A user who receives `3009` BE_REMOVED was removed, cannot rejoin and must contact the host.